An equity research assistant is on the whiteboard. It should run calculations in a hosted sandbox, pull the full text of web pages, and connect to the firm's internal tool servers. The firm buys Claude through Claude Models on Google Cloud (Google managed), which Google operates within its Agent Platform.

Several pieces of that sketch are unavailable on this offering. It doesn't support three server-side tools: code execution, web fetch, and advisor. It also doesn't support Agent Skills, the MCP connector, programmatic tool calling, or Claude Managed Agents.

The team can plan around what the offering does support. Tool use works through the Messages API, including the bash, browser use, computer use, memory, text editor, and web search tools. Web search is supported while web fetch is not, so the two need to be checked separately when the assistant's design is drawn up.